When an application needs the live audio, video, transcript, chat or screen share of a Zoom meeting while it is happening, and likewise for a webinar or a Video SDK session, the Zoom service that offers this real-time access is Realtime Media Streams, abbreviated RTMS. In the partner-built Zoom plugin for Claude (anthropics/knowledge-work-plugins), the skill that covers it is called `zoom-rtms`.